**Safety Cases, Safety Notices, files: which of these can `sk-ant-admin01-` keys call?**

*Planning a Claude Compliance API client around a Console Admin API key. What works?*

Files don't work, and the other two depend on when the key was made. A Console Admin API key reaches these parts of the Compliance API:

- The Activity Feed, through `read:compliance_activities`, if you created the key while the Compliance API was on for the organization.
- Safety Cases and Safety Notices, if you created the key while the Safety Cases API was available to the organization.

Any endpoint that needs a different scope, including those that read chats or files, answers this key with 403 Forbidden. Chats and files call for a Compliance Access Key, which only organizations in a Claude Enterprise tenant can have.